**In the thread list for my Claude Managed Agents session there's an entry with no parent at all. Orphan? Bug?**

Neither. That entry is the primary thread. In a Managed Agents multiagent session (beta), a coordinator agent delegates to other agents, and each of them runs in its own thread. The session-level event stream, the one your client already reads, counts as a thread too, and it is called the primary thread. `GET /v1/sessions/{sid}/threads` returns it next to the others, and you recognize it because its `parent_thread_id` is null. If you only want the delegated work, filter out the entry whose `parent_thread_id` is null and keep the rest.